**`InvalidParamsError` for deprecated MCP features**

`InvalidParamsError` (JSON-RPC code `-32602`), the error for invalid or malformed method parameters, also applies to two deprecated features in version 2026-07-28 of the Model Context Protocol (MCP). For logging, it is returned when the log level is invalid. For sampling, it is returned when a tool result is missing or when tool results are mixed with other content.